Leila's Zoom app for language tutors has to behave differently depending on where it is running: in the side panel, as a shared scene, or as part of someone's video. She also needs a way back to the panel when a lesson ends.

The Zoom Apps SDK reports this through `zoomSdk.getRunningContext()`:

```javascript
const { runningContext } = await zoomSdk.getRunningContext();
```

The value is `inMeeting` for the default sidebar panel. It is `inImmersive` in immersive mode, whether team or presentation. It is `inCamera` when the app runs as a virtual camera with off-screen rendering.

Leila doesn't set this value herself, since it changes automatically when `runRenderingContext()` starts a Layers API mode. To end the lesson layout, she calls:

```javascript
await zoomSdk.closeRenderingContext();
```

That call returns the app to the sidebar, and `runningContext` becomes `inMeeting`.